**Will committed capacity follow traffic to Claude Fable 5.2?**

No. Requests that move from `claude-fable-5` to `claude-fable-5-2` leave behind the tier that a capacity commitment applies to, because Claude Fable 5.2 isn't supported on Priority Tier while Claude Fable 5 is. A team that relies on such a commitment needs a separate capacity plan for the newer model, and that planning belongs on its migration checklist next to the model name change.